**Reading a local session list response from the Compliance API**

A Claude Enterprise organization that calls `GET /v1/compliance/apps/sessions/local` receives JSON shaped like this, shortened here to one item:

```json
{
  "data": [
    {
      "type": "compliance_local_session",
      "id": "clls_01HyLqMnOpQrStUvWxYzAbCd",
      "organization_uuid": "9a1e0000-0000-0000-0000-000000000000",
      "workspace_id": null,
      "user": {
        "id": "user_01HqRsTuVwXyZaBcDeFgHiJk",
        "email_address": null
      },
      "product_surface": "claude_code",
      "created_at": "2026-07-08T09:15:43Z",
      "updated_at": "2026-07-08T09:52:10Z",
      "tags": {}
    }
  ],
  "next_page": "page_AAEfQx7mPdLkq9Rt2VwHbZk"
}
```

Two top-level fields exist: the `data` array and the `next_page` token. Within an item, `workspace_id` and `user.email_address` can be `null`, and `tags` is an object that can be empty or hold entries such as `"cost_code": "CC-4410"`.

The `clls_` prefix marks a local session, one that ran on a user's machine; remote (cloud) sessions use `cse_`. Besides `claude_code`, a local `product_surface` can be `cowork`, `claude_science`, `claude_in_chrome`, or a value that begins with `office_agents`. The values `cowork_remote`, `claude_tag`, and `claude_projects` belong to remote sessions. Coverage is stable for Cowork, Claude Code, and Claude for Microsoft 365 and in beta for the other products.

The two timestamps have different jobs. `created_at` sets the order, newest first, with a fixed server-side order settling ties. `updated_at` reflects the last inference call, meaning the latest Claude API call the client made, and the `updated_at.gte` filter selects sessions whose last call is at or after a given time. That filter suits polling for activity since a previous pass, and adding it to `created_at` filters alters neither sorting nor paging.

Because `next_page` is not `null` here, another request is due, with the token sent as the `page` query parameter. Paging runs forward only, `has_more` does not exist, and `limit` caps each response (100 by default, 500 at most).